Before a partners' meeting, the chief financial officer of an employment and injury practice needs numbers on what an AI platform might change for the firm. Anthropic's case study on Eve Legal, a platform for plaintiff-side firms that runs on Claude, reports these results. Firms on Eve settled cases up to 60 days faster. Case life cycles ran 50% faster. Settlement values increased by up to 30%. Firms took on up to 30 additional cases per lawyer per year across personal injury, immigration, and labor and employment. The platform processed more than 12.5 million documents a month. Three of the figures carry the words "up to," so he should present the 60 days, the 30%, and the 30 cases as upper bounds reported in the case study.